**Why a saved login doesn't authenticate `claude --bare`**

Being signed in through claude.ai or the Console, or having `CLAUDE_CODE_OAUTH_TOKEN` set, does nothing for a Claude Code run in bare mode, since `--bare` uses none of those three. For the Anthropic API, create a key in the Claude Console and put it in the `ANTHROPIC_API_KEY` environment variable, or include an `apiKeyHelper` in the JSON passed to `--settings`. Runs that go through Microsoft Foundry, Amazon Bedrock, or Google Cloud's Agent Platform read provider credentials in the usual way.